**I assumed streamed thinking from Claude came as its own top-level event type, but I only see `content_block_delta`. Am I missing an event?**

No event is missing. In a Claude API message stream with extended thinking, reasoning and answer both arrive as `content_block_delta` events, and the difference sits one level down, in `event.delta.type`. A `thinking_delta` carries reasoning text in `event.delta.thinking`, while a `text_delta` carries final-answer text in `event.delta.text`. With the Anthropic Python SDK, where `stream` comes from `client.messages.stream(...)`, the branch looks like this:

```python
for event in stream:
    if event.type == "content_block_delta":
        if event.delta.type == "thinking_delta":
            print(event.delta.thinking, end="", flush=True)
        elif event.delta.type == "text_delta":
            print(event.delta.text, end="", flush=True)
```

On Claude Sonnet 5.5, request `thinking={"type": "adaptive", "display": "summarized"}` to receive a summary of the reasoning. The default display setting, `"omitted"`, leaves the thinking text empty.